`OfContainers.ID` points a later Messages API request at an existing container that has Agent Skills. In the Anthropic Go SDK the `ID` goes beside the same `Skills` as before. The follow-up also repeats the code execution tool and sends the history, with `response.ToParam()` ahead of the new user message.

```go
next := anthropic.MessageNewParams{
    Model:     "claude-opus-5-6",
    MaxTokens: 16000,
    Container: anthropic.MessageCreateParamsContainerUnion{
        OfContainers: &anthropic.ContainerParams{Skills: skills},
    },
    Tools: []anthropic.ToolUnionParam{
        {OfCodeExecutionTool20260521: &anthropic.CodeExecutionTool20260521Param{}},
    },
    Messages: []anthropic.MessageParam{
        anthropic.NewUserMessage(anthropic.NewTextBlock("Create a 3-slide presentation on X")),
        response.ToParam(),
        anthropic.NewUserMessage(anthropic.NewTextBlock("Add a fourth slide")),
    },
}
if response.Container.ID != "" {
    next.Container.OfContainers.ID = anthropic.String(response.Container.ID)
}
```